**Design note: an "Edit key" form for an internal admin tool**

*Goal.* Administrators need a form that edits one of the organization's existing Claude API keys. The form submits to Update API Key, a beta endpoint of the Claude API at `POST /v1/organizations/api_keys/{api_key_id}`.

*Inputs.* The name field maps to the `name` body parameter and is validated in the browser to accept between 1 and 500 characters, the limits of the endpoint. Status is a dropdown with `active`, `archived` and `inactive`.

*Confirmation panel.* After a 200 response, the tool shows context from the returned object's nested fields. Their shapes differ, so each one gets its own mapping, based on the endpoint's sample response:

- Creator: `created_by.id`, where `created_by.type` is `"user"`.
- Principal: `principal.user_id`, where `principal.type` is `"user_actor"`.
- Scope: `scope.workspace_id`, where `scope.type` is `"workspace"`.
- Key type: the top-level `key_type`, which is `"user"` in the sample.

These values come from one sample key, so the panel checks each `type` before reading the ID beside it.

*Failure handling.* The tool branches on `error.details.error_code` in the response body, since that field carries the endpoint's own error codes and the status alone is ambiguous. Status 400 accompanies `org_api_key_limit_exceeded` and `workspace_api_key_limit_exceeded`. Status 403 accompanies `api_key_requester_unconfirmed` and `sandbox_egress_restricted`. The banner displays the exact code.

*Fallback.* The endpoint can also return the Claude API's general HTTP errors. A default branch covers every response that matches none of the four codes and shows its status and body.